`status[]` and `actor_ids[]` are the filters on `GET /v1/organizations/spend_limit_increase_requests`, the Spend Limits API endpoint that lists members' requests for a higher spend limit. `status[]` accepts `pending`, `approved`, and `denied`. Results are ordered most recent first, and a request is left out when its requester is no longer a member of the organization. Only Claude Enterprise organizations can call it, using an Enterprise Admin API key with `read:spend_limits`. To pass several values, repeat the bracketed name:

```text
status[]=approved&status[]=denied
```